**Where does a token budget for a task go in a Claude request from Ruby? I only see `max_tokens`.**

Task budgets are a beta feature of the Claude API, and the Anthropic Ruby SDK sets them inside `output_config`, under the key `task_budget`. The budget is a hash with a `type` of `:tokens` and a `total`:

```ruby
response = client.beta.messages.create(
  model: :"claude-opus-5-6",
  max_tokens: 16000,
  output_config: { task_budget: { type: :tokens, total: 64_000 } },
  tools: [...],
  messages: [...],
  betas: ["task-budgets-2026-03-13"]
)
```

This request to Claude Opus 5.6 sets a 64,000-token task budget next to a `max_tokens` of 16000. Pass the beta name `task-budgets-2026-03-13` and use `client.beta.messages.create`, because `betas:` is valid only on `client.beta` methods.